**Is the Common Room weekly prep brief a single document in calendar order, with a summary at the top?**

Yes. The Common Room plugin's `weekly-prep-brief` skill has Claude compile one document sorted by meeting date and time. It opens with a week overview that flags three things: accounts with urgent signals (at risk, trial expiring, expansion opportunity), meetings that need special preparation or executive involvement, and the count of external calls with estimated time. The individual meeting entries follow that overview, in order of date and time.